`**/.claude/settings.local.json` is the pattern that Claude Code adds to your global git excludes file. It does so the first time it writes `.claude/settings.local.json`, your personal project settings file, in a git repository that doesn't already ignore it. Because the excludes file is global, the local settings file then stays out of your commits in every repository. One exception matters: when you created the file by hand and Claude Code hasn't written to it yet, add it to `.gitignore` yourself.